**How do I let Claude call functions from my own app through the API?**

Send a `tools` array in the body of your `POST /v1/messages` request to the Claude Messages API. The parameter is optional and holds definitions of the tools the model may use. Once it is present, the response can contain `tool_use` content blocks, each representing the model's use of one of your tools along with the input it generated. For client tools, your code then runs the tool with that input. If you want the model to see what happened, you can send the output back in `tool_result` content blocks. That last step is optional. Including `tools` also doesn't force a call, since the model may or may not return a `tool_use` block.